# Worked example: reviewing a merge request from self-managed GitLab in Claude Code

Priya's `origin` points at her team's self-managed GitLab server. She wants Claude Code to work on merge request 123 in a worktree, a separate working directory on its own branch.

**The command.** She quotes the argument so that the shell doesn't treat `#` as a comment marker:

```bash
claude --worktree "#123"
```

**The fetch path.** Claude Code decides what to fetch from the host of `origin`. On github.com it would fetch `pull/123/head`, and on gitlab.com `merge-requests/123/head`. Priya's server is neither. For self-managed GitLab, GitHub Enterprise and all other hosts, a `#` number uses whichever of `pull/` and `merge-requests/` exists. If both existed at different commits, she would follow the `Cannot use PR/MR #<number>` message.

Passing a URL fixes the kind of reference on such hosts: a merge request URL uses `merge-requests/` and a pull request URL uses `pull/`. The URL's host and repository are ignored, so the commit always comes from her `origin`.

**A missing file.** The new worktree lacks `vendor/tool/config.json`. The `vendor/` directory is gitignored as a whole, and her `.worktreeinclude`, the project-root list of gitignored files to copy into new worktrees, contains `**/config.json`. A `**/` pattern reaches into a wholly ignored directory under two conditions only: the directory matches the pattern, or the first name after `**/` appears in the directory's path, as `.claude` does for `**/.claude/skills/*.md`. Versions before v2.1.239 honored the first condition alone.

Priya names the directory in the pattern so that future worktrees get the file:

```text
vendor/**/config.json
```